**What does an approved spend limit increase request look like?**

*Q: Could somebody show me real-looking values for a request that went through? I want to know how the Claude API writes the outcome and the dates when I fetch a spend limit increase request.*

Anthropic's example response for the Claude API's Get Spend Limit Increase Request endpoint shows an approved request. These are the relevant fields, excerpted from the larger object:

```json
{
  "created_at": "2019-12-27T18:11:19.117Z",
  "period": "daily",
  "resolution": {
    "type": "decision"
  },
  "resolved_at": "2019-12-27T18:11:19.117Z",
  "status": "approved"
}
```

Here `status` is `"approved"` and `period` is `"daily"`. The `resolution` field is an object, not a plain string, and its `type` is `"decision"`. Both `created_at` and `resolved_at` are timestamp strings written in the form `"2019-12-27T18:11:19.117Z"`. These are sample values from one example request.